**Taking a Cowork design into Claude Code**

*Q: I've got a design in Cowork that I love! What's the easiest way to get it actually built in my project's code?*

Open the menu under the design's name and choose Hand off to Claude Code. Claude Desktop v3.1623.0 (2026-10-20) added this option to Cowork for moving from a design to an implementation.

The handoff works in one of two ways. It opens Claude Code with a prompt to build the design in your codebase, or it gives you that prompt so that you can paste it yourself. Either way, you start from a prepared prompt for building the design instead of writing one from scratch.